**`git clone` in the Claude Science Mac sandbox**

`git clone` can stop partway in Claude Science (beta) when the repository contains a Mac app. This happens with **Run directly on this Mac** or remote control, where code runs in a sandbox that blocks some file names used by Mac apps to help protect your Mac. The failure shows as `Operation not permitted`. The fix is to ask Claude to get the rest of the repository without the app.